**Q: `resource_details.parent` in Access Transparency: dead field? Safe to delete from my model?**

It's unpopulated for now rather than abandoned. On an `anthropic_access` event (the Compliance API Activity Feed's record of Anthropic personnel viewing your content), `resource_details.parent` is defined as the identifier of the accessed content's parent. An example is the ID of the conversation that contains a message. Until resources with parents are supported, the field is either `null` or omitted entirely, as here:

```json
"resource_details": { "type": "message", "id": "msg_1234ABCD" }
```

Model it as an optional value of type string or null, and handle both empty forms: a key set to `null` and no key at all. Any logic that needs a parent ID has nothing to work with today, while `resource_details.id` identifies the accessed content itself.